Some laptops at Hugo's engineering consultancy haven't had an app update in months, and he also installs Claude Code by hand on the build servers that staff reach over SSH. He needs to know how current everything must be. For Claude Desktop on 3P with Google Cloud's Agent Platform, the target is version 19.9903.1 or later on every device, in place before Claude Code's built-in safety check ends on February 16, 2027, at 10 AM Pacific Time (18:00 UTC). After that moment, turns in Auto mode, the mode in which a safety check reviews Claude's actions and blocks risky ones, can fail on earlier versions.

Order matters for Hugo. Administrators who install Claude Code on SSH hosts themselves update those hosts first, so he updates the build servers and then rolls the desktop update out to the laptops.